**Can someone give me a working curl command for grabbing a chat file from the Claude Compliance API? I have the file ID and my key in environment variables already.**

With the file's tagged ID (for example `claude_file_abc123`) in `CLAUDE_FILE_ID` and your Compliance API key in `ANTHROPIC_COMPLIANCE_API_KEY`, run:

```bash
curl https://api.anthropic.com/v1/compliance/apps/chats/files/$CLAUDE_FILE_ID/content \
    -H 'anthropic-version: 2026-10-21' \
    -H "Authorization: Bearer $ANTHROPIC_COMPLIANCE_API_KEY"
```

This sends a GET request to the "Download file content" endpoint, sets `anthropic-version` to `2026-10-21`, and passes the key as a bearer token in the `Authorization` header. What comes back is the binary content of the file.